The Production Lens is one of two analytical tools in the Claude Academy course "AI Fluency for creative work". It describes two things. Production Constraints are the baseline costs of making creative work, and they break down into Time, Effort, and Resources. Technological Complexity refers to how technology acts on those constraints.